Picture a team that wants its coding helper to keep the same persona and the same abilities in every session. That means holding steady which Claude model is used, what the system prompt says, which tools and MCP servers are reachable, and which skills supply context. Claude Managed Agents (beta) packages all of those choices into one reusable, versioned resource, and that resource is called an agent.